**Is the thread helper's automatic replay always clean?**

*I rely on the SDK thread helper with Claude message threads and a JSON output format. I assumed that its recovery strips out everything that shouldn't be resent. True?*

Only partly. After a `thread_not_found` error on a message thread (beta, header `message-threads-2026-08-12`), the helper sends the replay, a new create request with the full conversation, once by itself. It leaves out the `cache_control` breakpoints of earlier turns.

That replay can still include a response that stopped with `schema_enforcement_failed`, a stop that can occur on models later than Claude 5.5 when output doesn't match your schema. Such a response belongs outside a replay. When you get that stop, start a new thread without the response: if the helper's params end with that `assistant` message, remove it from `messages` first.